While a new Claude Enterprise MCP tunnel release is still unverified, every file of the install stays untouched. Once it passes, self-built images are rebuilt, the Helm or Docker Compose configuration is prepared, the change is applied, and a tool call tests the tunnel. Finishing this on one install doesn't cover the others, because each install of the tunnel stack gets its own run. Together these steps are the procedure named "Upgrade to a new release".